**When an MCP server's standard login lookup returns errors**

A platform engineer, Tomasz, can't sign in to a vendor's tool from Claude Code because the vendor's `/.well-known` addresses return errors. He does know the address of the identity provider's metadata document.

Claude Code lets him skip its default OAuth discovery chain for that Model Context Protocol (MCP) server. He sets `authServerMetadataUrl` in the `oauth` object of the server's config in `.mcp.json`:

```json
{
  "mcpServers": {
    "my-server": {
      "type": "http",
      "url": "https://mcp.example.com/mcp",
      "oauth": {
        "authServerMetadataUrl": "https://auth.example.com/.well-known/openid-configuration"
      }
    }
  }
}
```

The same setting suits someone who wants discovery routed through an internal proxy. Two conditions apply. The URL must use `https://`. Also, the `scopes_supported` list at that URL, meaning the permissions the metadata declares, overrides the scopes that the upstream server advertises, so Tomasz reads that list before signing in.